A quiz-generation app lets teachers pick among several Claude models from a dropdown. The developer wrote one shared request template with a single setting for how Claude reasons before replying, and assumed it would behave identically whichever model was chosen.

That assumption doesn't hold. The setting is the Messages API `thinking` field, which governs the reasoning Claude does before it answers. Three things depend on the Claude model: whether thinking is on by default, which values the field accepts, and what the model does with each value.

For example, `thinking: {"type": "disabled"}` turns thinking off only on models that accept that value. Extended thinking, a fixed token budget, is deprecated and belongs to earlier models. Claude Opus 5.6 (`claude-opus-5-6`) takes `{"type": "adaptive"}`.

The developer looks up the default and accepted values for each model in the dropdown and stores the `thinking` setting per model.